# Decision guide: what your gateway does to the Amazon Bedrock stream

Amazon Bedrock streams `InvokeModelWithResponseStream` responses in a binary event-stream format, labeled `Content-Type: application/vnd.amazon.eventstream`. Any gateway or proxy placed between Claude Code and Amazon Bedrock must pass along the body and headers as Bedrock sent them, `Content-Type` included. When it doesn't, the result depends on what was changed.

| What the gateway does | What Claude Code does |
|---|---|
| Rewrites `Content-Type` to another value | Rejects the response with an error starting `Bedrock streaming response has content-type`, naming the value received |
| Drops or blanks the header and leaves the body untouched | Assumes Bedrock's event stream, decodes it and keeps streaming |
| Drops the header and re-emits the stream as server-sent events | Can't decode the body and uses a slower non-streaming path on every turn |

The usual rewrite is `text/event-stream`, which comes from an integration that re-emits the stream as server-sent events. That error message also names the `CLAUDE_CODE_DISABLE_BEDROCK_CONTENT_TYPE_GUARD` variable.

## Choosing a fix

**You can change the gateway.** Configure it to forward the response body and its `Content-Type` header unmodified. This clears both the error and the non-streaming fallback.

**The header is dropped and the body is server-sent events.** Replies appear only once they are complete. Set `CLAUDE_CODE_DISABLE_BEDROCK_CONTENT_TYPE_DEFAULT=1` so that Claude Code reads the body as server-sent events.

**The gateway converts the stream and also accepts Anthropic Messages API requests.** A gateway that converts to server-sent events has stopped serving the Amazon Bedrock API. Connect to it as an LLM gateway with `ANTHROPIC_BASE_URL` in place of `CLAUDE_CODE_USE_BEDROCK`.